On a chess-coaching site, the compiler rejects a line that tries to trim Claude's move commentary as if it were a plain string. The developer assumed the reply text would sit directly in the response's `content` field.

In the Anthropic TypeScript SDK, `message.content` holds content blocks, which are objects that each carry a `type`. It is not a single string. The code loops over the blocks, checks that a block's `type` is `"text"`, and only then reads `block.text`:

```typescript
const client = new Anthropic();

const message = await client.messages.create({
  max_tokens: 1024,
  messages: [{ role: "user", content: "Comment on the opening 1. e4 c5." }],
  model: "claude-opus-5-6"
});

for (const block of message.content) {
  if (block.type === "text") {
    console.log(block.text);
  }
}
```

The trimming that failed earlier belongs inside the `if`, applied to `block.text`, where the commentary actually lives.